Use `code_execution_20260120` or a later version when a Claude API request pairs code execution with web search or web fetch tools dated `_20260209` or later. The entry belongs there when the application needs code execution for its own purposes, such as data analysis, file processing or visualization. The API rejects older code execution versions alongside those web tools.

```json
{
  "tools": [
    { "type": "web_search_20260318", "name": "web_search" },
    { "type": "code_execution_20260120", "name": "code_execution" }
  ]
}
```